When a task calls for editing an input, such as refactoring a mounted `main.py`, the result ends up in a separate file from the one that was mounted. Claude Managed Agents (beta) mounts uploads as read-only copies, which rules out in-place changes. The agent instead creates its altered version at a different sandbox path and continues from there. If that path is under `/mnt/session/outputs/`, the new file also becomes available through the Files API.